**Q: Our form builder adds `x-order` hints to schemas through Zod's `.meta()`. JSON Schema tools usually ignore unknown keywords, so will Claude Opus 5.6 ignore them too?**

It won't. On Claude Opus 5.6 and Claude Sonnet 5.6, a structured-outputs schema containing a keyword that isn't part of JSON Schema returns a 400. A custom `x-order` is one such keyword, and OpenAPI's `nullable` is another.

These keywords can arrive without anyone typing them into a schema directly. Zod's `.meta()`, Pydantic's `json_schema_extra` and an MCP server's schema can all introduce them. Don't count on the Claude SDKs to remove them: they're left in strict tools (`strict: true`) and in raw schemas. Inspect the final schema and take out non-standard keywords before sending it to these models.